Model support for the Claude Messages API tool loop with thinking, where Claude thinks, calls a tool and answers after getting the result, spans five families:

- Fable: `claude-fable-5-2`, `claude-fable-5-1`, `claude-fable-5`
- Mythos: `claude-mythos-5-2`, `claude-mythos-5-1`, `claude-mythos-5`, `claude-mythos-preview`
- Opus: `claude-opus-5-6`, `claude-opus-5-5`, `claude-opus-5`, `claude-opus-4-8`, `claude-opus-4-7`, `claude-opus-4-6`, `claude-opus-4-5-20251101`
- Sonnet: `claude-sonnet-5-6`, `claude-sonnet-5-5`, `claude-sonnet-5`, `claude-sonnet-4-6`
- Haiku: `claude-haiku-5-5`, `claude-haiku-4-5-20251001`